A build engineer is preparing a new host for a self-hosted Claude Code runner. Login on the host must be limited to one organization, and the `claude -p` commands that run inside the runner's sessions still need `--nested-model-access`. The host has no MDM policy, so she writes a managed settings file.

Two keys in `managed-settings.json` cover it, with the organization's UUID in place of the placeholder:

```json
{
  "forceLoginOrgUUID": "xxxxxxxx-xxxx-xxxx-xxxx-xxxxxxxxxxxx",
  "allowNestedModelAccessUnderForceLogin": true
}
```

`forceLoginOrgUUID` restricts login to that organization, and `allowNestedModelAccessUnderForceLogin`, which requires Claude Code v2.1.327 or later, allows nested model access on the host. She keeps this file on runner hosts only and doesn't reuse it for developer laptops. Because any program on the machine can pose as the runner, the forced login is no longer a security boundary once the second key is `true`.